A `200` with an empty `revoked_connection_ids` list doesn't always prove that a Linked billing customer is fully unlinked. If the call repeats an unlink that failed with `503` more than a day earlier, leftovers of the connections ended by that failed request go unrevoked, and OAuth tokens or billing access can survive. Inside the first day, backoff retries do succeed, though they also end any newer connection that the customer made. Both behaviors belong to the Claude API unlink endpoint, `POST /v1/user_profiles/{id}/unlink`, in the Claude Platform OAuth beta.